Smart reports, which analyze how a team uses Claude, are not open to every Claude Enterprise organization. Three setups rule the feature out: customer-managed encryption keys (CMEK), a HIPAA configuration, and a hybrid deployment that runs inference on the organization's own cloud provider. Using any one of these three means the organization can't use smart reports.